Ending a session in Claude Managed Agents doesn't remove its transcript. A session is a stateful resource, so the transcript stays stored up to the point when you delete it. Persistent agent memory, which is in beta and provided by memory stores, carries a data-retention note of its own: apart from self-hosted Managed Agents under Legacy ZDR, it has no eligibility for zero data retention (ZDR).